**Q: I'd expect the memo from Anthropic's `/ip-clause-review` skill to put the conclusion up top and sort the clauses by severity. Is that how it's laid out?**

Yes. The template in the claude-for-legal repository's ip-legal plugin opens with the work-product header, a title naming the counterparty and agreement type, the review date, the company's side for IP (Granting / Receiving / Both) and the governing law. Six sections follow:

1. Bottom line: two sentences, issue counts by severity and the named approver.
2. Assignment gap check.
3. Clauses by severity, grouped Critical to Low.
4. Cross-clause consistency.
5. Jurisdiction note.
6. Approval routing: who approves and what triggers automatic escalation, taken from the practice profile, the team's plugin configuration file.